A translation bureau set a rule for Slack guests on its workspace. Later, its developer switched Claude off in one channel, read the returned object, and found no trace of that rule. Had the update erased it?

```python
client = anthropic.Anthropic()

channel = client.beta.organization.claude_tag.slack_channels.update(
    "slch_011CZkZmRt4vNq8sHbYw2KdX",
    settings={"enabled": False},
)

print(channel.settings.enabled)
```

It had not. This Python call to the Claude Tag API (beta, Claude Enterprise organizations only) returns the channel with the settings stored on it. Values that the channel inherits from its workspace, or from the Slack defaults an organization owner sets in claude.ai, are not included. The guest policy, which sets what Claude does while a guest is present, lives on the workspace, so it is absent from the channel object. An omitted setting keeps its value, and the update changed only `enabled`.